**Q: I want to put the Chat SDK × Managed Agents demo on a public URL for a quick look and add auth later. It has a `getUser` function already, so I figure it's protected. Is it?**

A: It is not. `getUser`, in `src/bot.ts`, is the function that supplies the caller's identity, and the demo version trusts every caller. On an unprotected URL, anyone can run research on your bill and read every transcript. The quickstart's advice is to gate the deployment before it exists: turn on the hosting platform's access protection first. Treat that protection as a stopgap only, to be relied on until `getUser` performs real authentication.